**Worked example: asking Claude about a recent development before a big decision**

Priya runs a small import business and is about to place a large order. She has heard that shipping conditions on her route changed recently, so she asks Claude, Anthropic's AI assistant, what is happening and whether she should go ahead.

Claude's first reply reads smoothly, but Priya treats it with caution. Her question concerns current events, and in some subject areas Claude might not have been trained on the newest information. Prompts about recent news are therefore a situation in which Claude may get confused.

Her second answer from Claude is based on web search results and cites several websites. Priya knows that such a response depends for its quality on the sources underneath it, so she opens each cited page. On one of them she finds that a statement about delays referred to a single port. Without that context, she could have misread it as applying to her whole route. Reading the original content is what let her catch the possible misinterpretation.

The order involves a lot of money, which makes Claude's recommendation high-stakes advice. Priya scrutinizes it carefully and does not treat Claude as her only source of truth. She calls her freight contact, compares what she hears with the cited pages, and then decides on the order.